**The `sources` field in Claude Tag settings reads**

`sources` appears in the responses of Get Slack Channel and Get Slack Workspace, two Claude Tag endpoints in Anthropic's beta API. It names the settings level that each value comes from, and it does so whether or not the request sets `include_inherited=true`, the option that makes `settings` hold what applies instead of what the item stores. For a channel, the source of a value is how a caller separates the channel's own value from an inherited one. Whether the value is null is not the test.